**Q: Hand-rolled refusal handling: I copy the request body, swap the model and resend. Do I need to touch `speed`, and could that break the credit token?**

A: When your own code retries a refused fast mode request on a fallback model, delete `speed` from the copy to run at standard speed. Keep it only where you have fast mode on the fallback model, and in that case send any beta that fast mode needs.

For the credit token, the direction of the change matters. The Claude API has rules about which fields must match, and under them deleting `speed` keeps a credit token valid, while adding `speed` does not. Going from a fast request to a standard retry is therefore safe for the token. Turning a request without `speed` into a fast retry invalidates it.